A developer is building a recipe suggestion site in Python and has been hand-writing HTTP requests to reach Claude. The web server handles requests asynchronously, a nightly script runs step by step, and the team may later reach Claude through a cloud provider.

The Anthropic Python SDK covers all of these. It gives Python applications access to the Claude API, with both synchronous and asynchronous operations as well as streaming. The nightly script can use the `Anthropic` client and the web server the `AsyncAnthropic` client, both imported from `anthropic`.

The SDK also has integrations with five platforms:

- Amazon Bedrock
- Claude Platform on AWS
- Claude Models on Google Cloud (Anthropic managed)
- Claude Models on Google Cloud (Google managed)
- Microsoft Foundry

The base package is installed with `pip install anthropic`.